**Fast feedback while building an MCP server**

Developers of Model Context Protocol (MCP) servers in Python want to catch problems early. That involves revising tool implementations quickly, trying edge cases and error conditions, checking how tools interact and how state is managed, and debugging in real time. None of this requires separate test scripts or a connection to a full application, because the Python MCP SDK includes a browser-based tool for it: the MCP Inspector.